Each Claude Enterprise smart report, an account of what a team gets done with Claude and what it costs, includes recommendations gathered in one list. That list names two kinds of things: recurring workflows to turn into skills, and rules to add to the organization's code repository. It comes in addition to the report's breakdown of workstreams, spend, deliverables and points of friction.